**That `explanation` field in Claude's moderation JSON is just debug output for developers, isn't it?**

It has a user-facing job. In Anthropic's Python moderation examples for the Claude API, `explanation` is the means of giving feedback to users. The prompt asks Claude for a JSON object containing `violation`, `categories` and this line:

```
"explanation": [Optional. Only include if there is a violation.]
```

When input is blocked or a response is flagged, the recommended practice is informative, constructive feedback that helps the person understand why it happened and how to rephrase appropriately. You can remove the field to reduce output tokens, but doing so also removes the text that those examples rely on for user feedback.